**Q: I ran the two-copy co-folding test to see whether my binders stick to themselves. Am I right that this belongs under "robustness" in the binder-gauntlet dossier?**

Yes. In the dossier written under the binder-gauntlet skill (anthropics/life-sciences repository), robustness is topic 4, and self-association is one of its four items. The others are pose persistence, the refold of the binder alone, and binding-dead mutants for the lead designs. Pose persistence describes how well interface contacts and the binding pose hold across seeds and predictors. The refold-alone check folds the binder with no target present. A binding-dead mutant carries 2–3-residue hotspot knockouts or charge reversals at the designed interface, and its predicted confidence or pose is expected to collapse. Those mutants are reported for the leads only.